# Code review: a Claude chat helper in TypeScript

A pull request adds this helper, built on the Claude API's TypeScript SDK (`@anthropic-ai/sdk`):

```typescript
interface ChatTurn {
  role: string;
  content: string;
}

async function send(history: any) {
  try {
    return await client.messages.create({
      model: "claude-opus-5-6",
      max_tokens: 16000,
      messages: history,
    });
  } catch (error: any) {
    if (error.message.includes("rate")) {
      console.error("Rate limited - retry later");
    } else if (error instanceof Anthropic.APIError) {
      console.error(`API error ${error.status}:`, error.message);
    } else if (error instanceof Anthropic.AuthenticationError) {
      console.error("Invalid API key");
    }
  }
}
```

**Comment 1: string matching.** The first branch searches the message text for "rate". Error messages should never be string-matched to classify a failure. The SDK has a class for this case, so write `error instanceof Anthropic.RateLimitError`.

**Comment 2: unreachable branch.** `Anthropic.AuthenticationError` extends `Anthropic.APIError`, as all of the SDK's typed error classes do. An invalid key matches the `APIError` test first, so "Invalid API key" is never printed. Move the base class, with its typed `status` field, to the end of the chain.

**Comment 3: home-made type.** `ChatTurn` duplicates a structure that the SDK already defines. Delete it and type the history as `Anthropic.MessageParam[]`. The same guidance applies to other API data: use `Anthropic.Message` and `Anthropic.Tool` instead of writing equivalent interfaces.

The revised version also gains a branch for bad requests:

```typescript
async function send(history: Anthropic.MessageParam[]) {
  try {
    return await client.messages.create({
      model: "claude-opus-5-6",
      max_tokens: 16000,
      messages: history,
    });
  } catch (error) {
    if (error instanceof Anthropic.BadRequestError) {
      console.error("Bad request:", error.message);
    } else if (error instanceof Anthropic.AuthenticationError) {
      console.error("Invalid API key");
    } else if (error instanceof Anthropic.RateLimitError) {
      console.error("Rate limited - retry later");
    } else if (error instanceof Anthropic.APIError) {
      console.error(`API error ${error.status}:`, error.message);
    }
  }
}
```